Who writes an agent's stored knowledge, and how often it shifts, separates two things that are easy to confuse. One is auto-written by the agent at inference time and changes without end; that is memory. The other describes "how to do X," is tied to no particular run, stays stable and is altered only on purpose; that is a skill. Keeping the two apart is among the best practices from the team at Warp, the AI-powered terminal and agentic development environment.